A newsroom developer connects Claude to the paper's archive through an MCP (Model Context Protocol) server named `archive`. Interns' sessions should gain only the search tool partway through a conversation, while editors' sessions should gain everything the server offers.

Both cases use a `tool_addition` block in the Claude beta Messages API, which makes a tool available from that point onward. The difference is in the `tool` field. For one tool, `mcp_tool_reference` takes `server_name` and the tool's remote `name`, the same pair that an `mcp_tool_use` block carries:

```json
{
  "type": "tool_addition",
  "tool": {"type": "mcp_tool_reference", "server_name": "archive", "name": "search"}
}
```

For every tool in the server's toolset, `mcp_toolset_reference` takes only `server_name`:

```json
{
  "type": "tool_addition",
  "tool": {"type": "mcp_toolset_reference", "server_name": "archive"}
}
```

The editors' version spares her from listing the tools one by one.